**Review exercises with answers: session threads in Claude Managed Agents**

Session threads are the per-agent threads of a multiagent session. Try each exercise before reading its answer.

**Exercise 1.** Name the beta header that session threads require and the platforms that offer them.

*Answer.* The header is `managed-agents-2026-04-01`. Threads are in beta on all models and always on in the Managed Agents API, across the Claude API, Amazon Bedrock, Claude Platform on AWS, and Claude Models on Google Cloud (Anthropic managed).

**Exercise 2.** State the zero data retention (ZDR) and HIPAA status, with any exceptions.

*Answer.* Neither is available in general. Self-hosted Managed Agents under Legacy ZDR is the single ZDR exception, and HIPAA ineligibility extends to all Managed Agents sub-features. The endpoints concerned are `/v1/agents`, `/v1/sessions` and `/v1/environments`.

**Exercise 3.** This Python SDK code runs inside a tool confirmation handler's event loop. In which sessions may it be used, and how can it fail?

```python
for event_id in stop.event_ids:
    client.beta.sessions.events.send(
        session.id,
        events=[{"type": "user.tool_confirmation", "tool_use_id": event_id, "result": "allow"}],
    )
```

*Answer.* It allows every call listed in an idle event's `stop_reason.event_ids`. It suits only a session without custom tools that doesn't run in a self-hosted sandbox. If a subagent call's own event hasn't reached the primary stream yet, the confirmation can return a 400 error.

**Exercise 4.** A subagent calls a custom tool while two other threads keep working. Which event should trigger your handler?

*Answer.* The `agent.custom_tool_use` event cross-posted to the primary thread. `session.status_idle` is a poor trigger, because the session goes `idle` only after every thread has stopped `running`, and that can be long after the call.